`CreateFile` authorizes `POST /v1/files`, and `CreateBatchInference` authorizes `POST /v1/messages/batches` on Claude Platform on AWS. Denying these two `aws-external-anthropic` IAM actions on a workspace shuts those routes and no others. Getting, listing and deleting files are separate actions, as are getting, listing, canceling and deleting batches. Each of them stays governed by whatever Allow policies the principal has until it is added to the Deny statement by name.